# SuperBooks and Its Claude Connector

SuperBooks is bookkeeping software aimed at freelancers and small teams. It has a listing in the Claude marketplace at claude.com/marketplace/plugins/superbooks, where its tagline is "Financial OS for small businesses."

## What the product contains

SuperBooks gathers several bookkeeping functions in one product. Bank transactions come with AI categorisation. Alongside them are invoices, customers, a receipt inbox and document vault, a time tracker, and financial reports.

## What the connector adds

The SuperBooks connector is the link that lets Claude work on a user's books from that user's own SuperBooks account. Many of its operations line up with a part of the product:

- For transactions, Claude can list them, inspect them, and fix a category or a status.
- For invoices, Claude can find the ones that are unpaid or overdue.
- For customers, Claude can look up an existing record or add a new one.
- For receipts and documents, Claude can search them and can match a receipt to a transaction.
- For hours worked, Claude can track time.

## How Claude reaches the operations

The list of operations is long, but the list of tools is short. The SuperBooks connector serves Claude two tools, `search_tools` and `execute_typescript`, and Claude reaches the bookkeeping operations through that pair. Fixing a category, adding a customer and matching a receipt therefore do not appear as separate entries in the listing's tool list, which names only those two tools.